**Decision guide: which `tool_result` to return for a computer use call**

Every call that Claude makes through `computer_toolset_20260801` on the Claude API needs an answer from your application, and the right answer depends on what happened. A call names a member tool such as `screenshot`, and several calls in one turn form a batch action. All the answers below carry `"toolset_name": "computer"`.

| What happened | `content` | `is_error` |
| --- | --- | --- |
| `screenshot` succeeded | A list holding an image block | Not set |
| The capture failed | A short description | `true` |
| The coordinate was outside the display bounds | A short description | `true` |
| The action failed to run | A short description | `true` |
| An earlier action in the batch failed | The halt text | `true` |

**A successful screenshot.** Answer with an image rather than text. The content is a list:

```json
[{"type": "image", "source": {"type": "base64", "media_type": "image/png", "data": "<base64 PNG>"}}]
```

**Any of the three failures.** They share one shape, and only the message changes. Write a message that says what went wrong. A failed capture is reported in a user message like this:

```json
{
  "role": "user",
  "content": [
    {
      "type": "tool_result",
      "tool_use_id": "toolu_01A09q90qw90lq917835lq9",
      "toolset_name": "computer",
      "content": "Error: Failed to capture screenshot. Display may be locked or unavailable.",
      "is_error": true
    }
  ]
}
```

**A call that comes after a failure in the same batch.** Don't run it, and don't leave it unanswered. Give it its own `tool_result` with `is_error: true` and this halt text: "Not executed: an earlier computer action in this turn failed."